**Q: Quick history check: in what order did Anthropic's Java, Ruby and Go SDKs for the Claude API go stable?**

Java came first, then Ruby, then Go, all in 2025.

- **Java SDK:** moved from beta to its first stable release on March 31, 2025.
- **Ruby SDK:** launched in beta on April 9, 2025, and reached its first stable release on May 21, 2025.
- **Go SDK:** moved from alpha to beta on March 31, 2025, the day Java went stable, and reached its first stable release on May 22, 2025.

Ruby beat Go to stable by one day, even though the Go SDK had entered beta before the Ruby SDK launched.